**Runbook check: the exact clicks and the success signal**

*I'm documenting how we put a workspace under our own KMS key on Claude Platform on AWS. After the key's been added, what does the operator click, and how do they know it saved?*

Customer-managed encryption keys (CMEK) are attached one workspace at a time, on the Claude Console's Data retention page:

1. Select the workspace in the dropdown at the top.
2. Under **Encryption key**, choose the key and click **Save**.
3. Tick the checkbox confirming that you have read the CMEK documentation, then click **Confirm**.

Success looks like **Workspace settings updated.** Put a warning above step 1: the key can't be removed or replaced afterwards, and attaching turns on Access Transparency, which can't be turned off.